Request code that names a Claude model released a generation or two before the current model in its tier deserves a flag during a cost review. Staying on the older model is not automatically the cheaper path, since Claude API spend is judged by cost per completed task, not cost per token. The flag points to a specific lever on the list of candidates: moving the workload up to the current model in that tier.